A developer whose requests on Claude Platform on AWS all run through the Default Workspace has to move that traffic before it can be covered, since the Default Workspace has no way to use the feature. Reusing some other existing workspace isn't the intended route either. The path is to create a new workspace for the purpose, however many already exist, and that is where Enterprise Frontier Safeguards (EFS, in beta) gets turned on.